The stop reason of a streamed Claude API response is the last piece of information to arrive, and it determines whether a streamed tool call is safe to run. Claude's safety classifiers check the response while it streams and can refuse it even after a complete tool call has reached the app. In the Messages API, that outcome shows up as `stop_reason` `"refusal"`. An app should therefore queue any tool that changes something and execute it only once the stop reason is known.